Amazon Bedrock, Google Cloud, and Microsoft Foundry are third-party cloud platforms, and Claude Code sessions run through them do not produce Compliance API session transcripts. Two more exclusions apply. One is Claude Code authenticated with a Claude Console Developer API key. The other is Claude Code cloud sessions, including cloud scheduled tasks (formerly routines), which are captured only if the session belongs to a project in the new projects experience. Coverage of that projects experience is in beta.